**Where connection-routing products appear in the MCP matrix**

Some products in the Model Context Protocol (MCP) ecosystem have the job of managing or routing the connections that run between MCP clients and MCP servers. Someone checking which official MCP extensions such a product supports should look in the MCP Extension Support Matrix under the heading "Platforms and gateways." Chat assistants, IDEs and coding agents are listed elsewhere, under host applications, and libraries for building a client or agent go under frameworks and SDKs. The community maintains the matrix.